`helm uninstall` and `docker compose down` are the commands that stop an MCP tunnel stack on Claude Platform (research preview). Helm deployments use one command for both normal teardown and a suspected breach, whereas Docker Compose adds `--timeout 0` in the breach case.

```bash
# Helm: teardown or suspected breach
helm uninstall mcp-tunnel -n mcp-tunnel

# Docker Compose: normal teardown
docker compose down

# Docker Compose: suspected breach
docker compose down --timeout 0
```